**Q: We've maintained Claude Code marketplaces for a while, and I assumed `"source": "./plugins/formatter"` works no matter how users register the marketplace. Is that right?**

No, it depends on the marketplace source, the object that says where Claude Code fetches the marketplace file itself. A relative plugin path can resolve only when Claude Code has the marketplace's files. Claude Code has them for four marketplace source types: `github`, `git`, `file`, and `directory`.

Two other types don't support relative paths. A `settings` marketplace source rejects them outright. A `url` marketplace source brings down only `marketplace.json`, which leaves nothing for the path to resolve against, so each plugin there needs an object source such as `github` or `git-subdir`. Check which type your users rely on before committing to `./` paths.